The Linked Identity Terms and the Linked Billing Beta Terms set out how an application may use the Claude name and logo on the buttons of Claude Platform OAuth (beta). The Linked Identity Terms, at anthropic.com/legal/linked-identity-terms, apply to the sign-in button. The Linked Billing Beta Terms, at anthropic.com/legal/linked-billing-terms, apply to the Linked billing button, which reads "Link your Claude organization".